The head of a testing group hears that developers are getting a coding assistant and assumes that it will only speed up the typing of new code, leaving debugging and test work untouched. She would like evidence either way.

The IDC Business Value Solution Brief for Claude Code, sponsored by Anthropic, reported something broader at the four U.S. organizations that it examined. Time savings from Claude Code were spread across the software development life cycle. IDC listed time freed on tasks such as repetitive coding, design, debugging, and testing. The study also described how developers redirected their time, spending less of it on boilerplate and repetitive coding. For her group, the relevant point is that testing and debugging both appear among the tasks named, as reported by engineering leaders interviewed in Q1 and early Q2 of 2026.